An engineer building an invoice-fetching agent notices that pop-up alerts, new tabs and downloads happen in his browser, and he needs a way to tell Claude about them.

Every driver for the beta browser toolset (`browser_toolset_20260801`) in the Anthropic Python SDK implements `_browser_state(context)`, its report of the browser. The SDK calls it after every call, including failed and refused ones.

```py
def _browser_state(self, context: BetaToolsetCallContext) -> BetaBrowserState:
    return BetaBrowserState(
        tabs=[{"tab_id": t.id, "title": t.title, "url": t.url, "active": t.active} for t in self.backend.tabs()],
        state_changes=self.backend.drain_changes(),
    )
```

The report lists every open tab and drains the state changes that his own backend collected. Those cover tabs opened and downloads, using the generated `BetaBrowserStateChange*Param` types. They also include a `BetaDialogDismissed(kind=..., message=...)` for every native dialog he dismisses, since no member tool answers a dialog. He must catch failures inside the method, because an exception from it stops the run.